# Code review: a load-test script built on the MCP Inspector CLI

The submitted script was meant to send exactly 500 calls, at no more than 50 per second, to an MCP server's `search` tool:

```bash
mcp-inspector --cli <server> --method tools/call --tool-name search \
  --tool-arg query=mcp --load --load-requests 500 --load-rate 50 --app-info
```

**Blocking: drop `--app-info`.** The CLI rejects `--load` alongside `--app-info`, as it does alongside `--output-format`, `--list-stored-auth` and `--print-handoff`, or with a method other than `tools/call`. The command exits `1` with the envelope `code` `load_flag_conflict`. Without that flag, the command does what was intended:

```bash
mcp-inspector --cli <server> --method tools/call --tool-name search \
  --tool-arg query=mcp --load --load-requests 500 --load-rate 50
```

**Suggestion: consider a warm-up.** As written, the earliest calls count toward the results. `--load-warmup <sec>` runs first for the given time, using the same concurrency and rate, and excludes those calls from every figure.

**Suggestion: improve visibility.** A progress line goes to stderr every `5` seconds by default, and `--load-progress <sec>` changes that frequency. To see how behaviour shifts during the run, `--load-interval <sec>` additionally reports it as a time series, in buckets of the given length.

**Suggestion: let the Inspector judge the result.** The script has no pass criteria. The threshold flags cover error rate (`--load-max-error-rate`), latency percentiles (`--load-max-p50`, `--load-max-p95`, `--load-max-p99`) and throughput (`--load-min-throughput`). To compare a run against a baseline, use `--load-baseline` and `--load-max-regression`. When adding flags, remember that certain pairs of `--load-*` flags cannot be combined and trigger the same `load_flag_conflict` exit.